After a dependency upgrade done with Claude Code, Tomás merged a pull request touching thousands of lines, mostly in `package-lock.json` and refreshed test snapshots. The lines credited to Claude Code barely moved.

That is expected. PR attribution, which finds Claude Code's code in merged pull requests for contribution metrics, skips files whose name or path looks auto-generated. Examples include:

- Lock files: package-lock.json, yarn.lock, Cargo.lock, and similar
- Generated code: Protobuf outputs, build artifacts, minified files
- Build directories: dist/, build/, node_modules/, target/
- Test fixtures: snapshots, cassettes, mock data

Both his lock file and his snapshots fall under these categories, so they weren't analyzed. Contribution metrics are in public beta on Claude for Teams and Claude for Enterprise for repositories on github.com, and are unavailable with Zero Data Retention or customer-managed encryption keys.